**Finding the cycle a Linear team is in now**

An agent asking Linear which cycle a team is running might guess at a field named `currentCycle`, or `previousCycle` for the one before. Neither field exists in Linear's GraphQL API. The running cycle is read through `activeCycle` on the team, and the team's cycles are listed through `cycles(filter, first)`. Anthropic records both the correct names and the nonexistent ones in the linear-api skill of its claude-tag-plugins repository.

```graphql
team { activeCycle }
```